**Verifying Nextflow with nf-core/demo**

The nf-core demo pipeline, `nf-core/demo`, is the test that the nextflow-development skill's installation guide uses to verify a Nextflow installation. The guide, part of Anthropic's bio-research plugin, runs the pipeline with the `test` and `docker` profiles, sends the output to a directory called `test_demo`, and then lists that directory.

```bash
nextflow run nf-core/demo -profile test,docker --outdir test_demo
ls test_demo/
```